Game archives for a chess-coaching app are downloaded to `/tmp/games` by a background job that starts alongside the agent. The agent searches its own folder, finds no games, and reports that it has nothing to analyze.

Two things are off in this Claude Managed Agents (beta) setup with self-hosted sandboxes, where the app's own code launches a sandbox for each session and supplies its files.

The first is location. Staged files belong in the working directory. An in-sandbox Python worker built like this works in `/workspace`:

```python
worker = EnvironmentWorker(client, workdir="/workspace")
```

The second is timing. The files should be in place before any tool runs, so a download racing the agent is the wrong design. The spawn script or `--on-work` handler should retrieve the session, read the archive's reference from `metadata`, finish copying the games into the working directory, and only then let the worker start running tools.